A dashboard that nests each thread under the workflow run that produced it can do the sorting as soon as a thread is announced. Claude Managed Agents (beta) puts the owning run's identifier on the `session.thread_created` event, and repeats it on the thread itself for later reads. A value of `null` in either spot means no dynamic workflow run created the thread, so it goes outside every run's group. The field holding this value is `workflow_run_id`.